**`ResultMessage.result` (Python Agent SDK)**

`ResultMessage`, imported from `claude_agent_sdk`, carries the final answer of a `ClaudeSDKClient` query in its `result` attribute. In the Python Agent SDK, a program reads it inside the `receive_response()` loop after two checks: the message is an instance of `ResultMessage`, and its `subtype` equals `"success"`.

```python
import asyncio
from claude_agent_sdk import ClaudeSDKClient, ResultMessage


async def main():
    async with ClaudeSDKClient() as client:
        await client.query("Hello Claude")
        async for message in client.receive_response():
            if isinstance(message, ResultMessage) and message.subtype == "success":
                print(message.result)


asyncio.run(main())
```